Before a planned cleanup, Hana, who keeps the infrastructure inventory for a game studio, wants to see every workspace connected to one particular sign-in rule without changing anything. List Federation Rule Workspaces, one of the Claude API's beta organization endpoints, answers that question for a workload identity federation (WIF) rule. It is a `GET` request, and the path takes the rule's ID as `{federation_rule_id}`:

```
GET /v1/organizations/federation_rules/{federation_rule_id}/workspaces
```

Reading the list takes the same credential as adding or removing a workspace. Hana needs an OAuth access token with the `org:admin` scope, obtained from `ant auth login --scope org:admin` or from a WIF rule. An Admin API key is not accepted for this call.